`CodeExecutionToolResultBlock` is a second form that code execution output can take in the Anthropic Go SDK, in place of `BashCodeExecutionToolResultBlock`. It can appear when another tool in the request lists code execution in its `AllowedCallers`, which `web_search_20260209` and later versions do by default. The block has the same `Content.Stderr` and `Content.ReturnCode`, and it has `Content.Stdout` unless the result is encrypted.

```go
case anthropic.CodeExecutionToolResultBlock:
    switch b.Content.Type {
    case "code_execution_result":
        fmt.Println("stdout:", b.Content.Stdout, "exit:", b.Content.ReturnCode)
    case "encrypted_code_execution_result": // no readable stdout
        fmt.Println("encrypted output, exit:", b.Content.ReturnCode, "stderr:", b.Content.Stderr)
    default:
        fmt.Println("error:", b.Content.ErrorCode)
    }
```